Empty thinking text in a Claude response is the default on Opus 4.7 and later, Sonnet 5 and later, Fable 5/5.1/5.2 and Mythos 5/5.1/5.2, because those models omit thinking display unless asked. A Java application that wants to show a summary of the thinking has to request it on the adaptive thinking config, setting display to `SUMMARIZED`:

```java
MessageCreateParams params = MessageCreateParams.builder()
    .model("claude-opus-5-6")
    .maxTokens(16000L)
    .thinking(ThinkingConfigAdaptive.builder().display(ThinkingConfigAdaptive.Display.SUMMARIZED).build())
    .addUserMessage("What is 27 * 453?")
    .build();
```